If a colleague granted Anthropic's app its role by hand in the Azure portal, or by any method other than the commands that Claude Platform's Verification Portal provides, linking the Azure subscription may end in “Couldn’t verify access”. Check this when the portal's listed causes don't fit. Remove the assignment made that way first. A subscription owner then runs the second of the Verification Portal's two commands once more. The assignment in question is the app's Reader role.